**Blocked domains under a `block` default policy in Claude Desktop's built-in browser**

An organization can run Claude Desktop's built-in browser with a default domain policy of `block`, set through the managed configuration key `builtinBrowserDefaultDomainPolicy`. Under that policy, the separately configured blocked domains are applied too, a behavior that Claude Desktop gained in v19.9903.0 on 2026-12-10. Administrators configure those blocked domains in the key `builtinBrowserBlockedDomains`.